**Click path for making a Claude CMEK key in the AWS KMS console, start to finish?**

Have the key policy for your customer-managed encryption key (CMEK) ready in a text editor, then:

1. In the AWS KMS console, switch to the key's region, open **Customer managed keys** and click **Create key**.
2. Configure a symmetric, single-Region key with usage **Encrypt and decrypt** and key material origin **KMS**.
3. Enter an alias, such as `anthropic-cmek`.
4. Select no key administrators.
5. Select no key users, and add nothing under **Other AWS accounts**, because the policy already grants the needed access.
6. At **Edit key policy**, click **Edit** and replace the whole policy with yours.
7. On **Review**, click **Finish**.

Afterward, open the key and copy its ARN for whoever adds it in Claude.